**Q: I'm new to this. How should I word a request so Claude Code writes tests that look like the ones we already have?**

Give Claude Code two references: the source file that needs tests and a directory of existing tests whose style it should follow. It also helps to name the cases you care about. For example:

```
> add tests for @src/billing/invoice.ts — cover the edge cases around partial refunds. match the style of the existing tests in tests/billing/
```

Here `@src/billing/invoice.ts` is the code to be tested, partial refunds are the edge cases to cover, and `tests/billing/` is the style reference. This pattern fits a source file that lacks coverage, and it also fits when you need extra edge-case tests that match your project's existing test conventions.